A data analyst returns from a long leave, opens Claude Code on her old laptop and finds that things her colleagues use daily are refused. Her installation is out of date. A model, auto mode or an organization can each require a newer Claude Code version, and the message shows which one is asking.

A model requirement reads `Claude Code ... does not support this model; version ... or newer is required`. For auto mode, the message is `Auto mode needs a newer version of Claude Code`. An organization's requirement appears as `Claude Code ... or later is required for your organization` or as `Claude Code ... is older than the minimum version required by your organization's policy`.

All four are request errors. Where the message states a required version, that number is the one her Claude Code installation has to reach.